**Q: Am I right that the Product Counsel Plugin's skills still run without a legal research tool, just with unverified citations?**

That's correct. The skills in Anthropic's claude-for-legal Product Counsel Plugin work either way. Even so, the plugin's README advises connecting a research tool (CourtListener) first, because the citation guardrails depend on it. Without one, every citation is tagged `[verify]`, and the reviewer note above each deliverable records that sources weren't verified. Connecting the research tool only shifts verification work off your plate; when it is absent, checking those citations falls to you.